A developer at an events agency is writing the messages that attendees see when a lobby kiosk cannot get into a call. He wants separate wording for arriving too late, arriving too early, a full room and outdated software.

The Zoom plugin's troubleshooting guide for the Zoom Meeting SDK on Windows gives a meeting error code for each case. Code 6, `MEETING_FAIL_MEETING_OVER`, means the meeting has ended, and the advice is to join a different meeting. Code 7, `MEETING_FAIL_MEETING_NOT_START`, means the meeting hasn't started, so the user waits for the host to start it. Code 9, `MEETING_FAIL_MEETING_USER_FULL`, means the meeting is at capacity, and the options are to wait for a slot or use livestream. Code 10, `MEETING_FAIL_CLIENT_INCOMPATIBLE`, means the SDK version is incompatible, and the fix is to update the SDK.